**Q: None of our connected systems returned a beneficiary for a client's IRA. Am I right that the estate brief treats this as unknown and not as a gap?**

Yes. The estate-and-tax-brief skill in Anthropic's Claude for Financial Advisors plugin treats a beneficiary that no system reported as missing data, not as an empty designation. Claude is told to pass it to titling-compare, the subagent that checks accounts against the estate plan, as missing and never as "none". The account then comes back "can't compare — actual" on its beneficiary instead of as a missing-beneficiary flag. A beneficiary gap becomes a flag only when a system that reports beneficiaries shows none on file.